The Mastercard Developers plugin for Claude, which connects an AI assistant to Mastercard's developer platform, has nine tools. Its Claude marketplace listing gives them in this order:

- `get-services-list`
- `get-documentation`
- `get-documentation-section-content`
- `get-documentation-page`
- `get-api-operation-list`
- `get-api-operation-details`
- `get-oauth10a-integration-guide`
- `get-oauth20-integration-guide`
- `get-openfinance-integration-guide`

Every name begins with `get-`, and the last three end in `-integration-guide`.